**Q: A colleague told me to click Add next to Folder on the project page, but mine only says Context and Memory. Are we looking at the same app?**

You are, on different versions. In Claude Desktop on third-party (3P), a project's page lists the project's tasks and chats and has rows named **Instructions**, **Memory**, **Scheduled**, and **Folder**. Version 20.3155.0 or later also has a **Files** row, where you can add files to the project.

Your layout is the one from before version 19.9903.0, which has **Context** and **Memory** headings in place of the rows. There, the project's folders appear under **Context**, and the **+** beside **Context** does the same job as **Add** beside **Folder**.